Before a Claude Managed Agents session can iterate toward a defined outcome (a beta feature), you must supply the criteria by which its artifact is scored. They are written in markdown, for instance as a heading with bullets beneath it:

```markdown
## Output Quality
- Key assumptions are on a separate "Assumptions" sheet
- Sensitivity analysis on WACC and terminal growth rate is included
```

This per-criterion scoring document is the rubric, and it cannot be omitted when defining an outcome.